**What exactly left beta-header status on the Claude API on December 17, 2024? I need the complete list.**

Five features became available in the Claude API without a beta header that day:

- **Models API**, for querying available models, validating model IDs and resolving aliases.
- **Message Batches API**, for asynchronous processing of large batches of messages.
- **Token counting API**, for calculating token counts before sending messages to Claude.
- **Prompt caching**, for caching and reusing prompt content.
- **PDF support**, for analyzing both the text and the visual content within PDF documents.

A beta header is the request header that opts a call into a beta feature. From that date, requests using these five features no longer needed one.